A support-desk product restricts its agent to the vendor's help site, and an engineer is writing a dashboard that counts how often the agent tries to go elsewhere. Blocked page reads show up, but blocked search hits never do.

That difference is how the domain filters in Claude Managed Agents behave at run time. When `web_fetch` is called with a URL outside its list (`allowed_domains` or `blocked_domains` on its `configs` entry), the agent receives an error result: the `agent.tool_result` event has `is_error: true`, and its content names `url_not_allowed`. `web_search` works differently and silently omits results outside its list, with no error to mark the omission. The dashboard can count rejected fetches by watching `agent.tool_result` events for `is_error: true` and `url_not_allowed`, while filtered search results leave no such signal to count.